`dangerouslyAllowBrowser: true` was the switch that Anthropic provided on August 22, 2024, when it added support for using the Claude API SDK in browsers. A developer set it in the SDK instantiation, meaning the point in the code where the SDK is created:

```
dangerouslyAllowBrowser: true
```

Setting the option to `true` there enabled browser usage of the SDK.